Enterprise Frontier Safeguards (EFS), when turned on for a Claude Platform on AWS workspace, brings Access Transparency with it unless the workspace already has it. Access Transparency records Anthropic personnel access to the data it covers, and you can't turn it off. It depends on the Compliance API: with that API off, Access Transparency can't turn on, so Anthropic refuses the save. EFS is in beta.